"Can it use fewer tokens without getting sloppy?" asks the product manager of a recipe-import tool. The tool's agent, built on the Claude API, reads cooking blogs and turns them into structured recipes. So far the developer has tried to steer it by rewriting the prompt with phrases like "be brief" one week and "be careful" the next.

The Claude API has a parameter for this tradeoff. Effort adjusts the balance between Claude's thoroughness and its token efficiency, and it is set inside `output_config`:

```
output_config: {effort: "medium"}
```

Lower effort produces fewer and more consolidated tool calls, less preamble and terser confirmations. `medium` is often a favorable balance, and `max` suits work where correctness matters more than cost. The developer confirms that the chosen model supports effort, then compares settings on a batch of recipes while leaving the prompt unchanged.